# The Life of an OAuth Token in Claude Code

For SSE and HTTP servers that speak the Model Context Protocol (MCP), Claude Code automatically handles the complete OAuth 2.0 flow. The authentication reference in the mcp-integration skill of the plugin-dev toolkit describes the stages, arranged here in order.

**First use.** A user attempts to use an MCP tool, and Claude Code detects that authentication is needed.

**Consent.** Claude Code opens a browser for OAuth consent. The user sees the required scopes, meaning the permissions being requested, at this point. Those scopes are set by the MCP server, and plugin authors are advised to document them in the README.

**Authorization and storage.** The user authorizes in the browser, after which Claude Code stores the tokens securely. They are encrypted at rest, and plugins have no access to them.

**Expiration.** When a token expires, Claude Code refreshes it automatically.

**A failed refresh.** If the refresh does not succeed, Claude Code prompts the user to re-authenticate.

**A change in scopes.** New scopes may require the user to re-authorize. The server's own documentation is the place to check which scopes are required.

**Sign-out.** Signing out clears the stored tokens.